The `x-zm-signature` and `x-zm-request-timestamp` request headers are the two values that Zoom's official Team Chat sample chatbots read when checking an incoming webhook. The Team Chat samples reference in the partner-built Zoom plugin for Claude, kept in the anthropics/knowledge-work-plugins repository, analyzes ten of these samples and reports that all of them verify webhook signatures. Its shared verification code begins by pulling both headers from the request:

```javascript
const signature = req.headers['x-zm-signature'];
const timestamp = req.headers['x-zm-request-timestamp'];
```